A Claude Code user on an Enterprise plan who has not chosen a model can see the starting model their admin selected by looking in `/model`. Admins can set that model for new conversations across chat, Cowork, and Claude Code, as the Claude changelog announced on July 1, 2026. In `/model`, the admin's choice is displayed as either "Org default" or "Role default".